A developer on a podcast-transcript search tool likes to do everything in one shell window. She tests her team's own agent server there, and she plans to launch her coding assistant and restart her containers from the same prompt.

With self-hosted Claude Managed Agents, she should split that work. Pointing the official SDK and the `ant` CLI at the server means exporting `ANTHROPIC_BASE_URL` (the server's address) and `ANTHROPIC_API_KEY` (the server API key). Claude Code and `docker compose` read those same variables, so neither should be run where they hold the server's values.

Her setup becomes two windows:

* **A terminal kept for the server:** both variables are exported here, and it runs SDK scripts and commands such as `ant beta:agents list`.
* **Another terminal:** Claude Code and `docker compose` run here, without those exports.